An onboarding ticket at a satellite-imagery company reads, "Obtain the special Anthropic key for pulling organization events." The assigned developer has been stuck on it for two days. The company's Claude workloads run on Claude Models on Google Cloud (Anthropic managed).

The ticket assumes the wrong kind of authentication. The endpoints in question form the Compliance API, at `/v1/compliance/*`. On Claude Models on Google Cloud (Anthropic managed), the Compliance API is called with the platform's credentials instead of a key. Claude Platform on AWS follows the same rule.

The keys that the ticket's author had in mind, a Compliance Access Key (`sk-ant-api01-...`) or an Admin API key (`sk-ant-admin01-...`), are the route outside those two platforms. The developer can rewrite the ticket so that the event-pulling service authenticates with the platform's credentials.